A development worker visits mountain villages where most services are hours away, yet many households have a phone with signal. She is collecting views on what technology might do for such places. Nicolás Loeff, CTO of BrainLogic, the startup behind the Claude-powered assistant Zapia, offered a prediction in Anthropic's case study. He said AI will help people in remote regions who lack access to most services but have a cell phone connection, because they can talk to a personal AI assistant about their problems "and get responses in their own dialect and cultural context." Loeff also said that "AI has the potential to democratize high-quality services across Latin America, regardless of location or economic status." These statements are his outlook, not reported results.